The {EARLIER} slot in the worker prompt of the math-proof plugin's siege skill is an empty line, except when launching a query that the wave's latest `answers` run of the bookkeeping script reported "partial". In that case it points the new worker to the unfinished answer at DIR/{Q}.partial.md, where DIR is the run directory and {Q} the query file stem. The worker is told to use whatever in it it can check itself, trust none of it as established, and write its own complete answer to DIR/{Q}.answer.md, finishing with the end line `=== END OF ANSWER {Q} ===`.